A developer at a small accounting firm calls the Claude API from a nightly C# job. He wants one handler that logs whatever the client library itself reports as going wrong, without listing a dozen error types.

In the Anthropic SDK for C#, everything the SDK throws on its own behalf derives from `AnthropicException`, in the `Anthropic.Exceptions` namespace, so callers can catch the family in one clause:

```csharp
using Anthropic.Exceptions;

try
{
    var message = await client.Messages.Create(parameters);
    Console.WriteLine(message);
}
catch (AnthropicException e)
{
    Console.WriteLine(e);
}
```

Here `client` is an `AnthropicClient` and `parameters` is a `MessageCreateParams`. The clause covers service errors, transport failures, data that doesn't fit the models and client-side configuration problems. Some exceptions are deliberately outside the family: argument errors, `NotSupportedException`, and cancellation or client-side timeouts pass this handler by.